The OAuth flows guide in the Zoom plugin for Claude, part of Anthropic's knowledge-work-plugins repository, compares four Zoom OAuth flows by grant type, the value sent as `grant_type` in a token request. Server-to-Server (S2S) OAuth uses `account_credentials`. User OAuth uses `authorization_code`. Device Flow appears in the comparison table as `device_code`. The Chatbot flow uses `client_credentials`. An S2S token request body, for example, is built like this:

```javascript
qs.stringify({
  grant_type: 'account_credentials',
  account_id: process.env.ZOOM_ACCOUNT_ID
})
```